A restaurant ordering kiosk has two services that asked for quicker replies. The upsell service calls `claude-opus-4-6` and the menu question service calls `claude-opus-4-7`, both with `speed: "fast"`. In early July 2026 the on-call engineer assumed that they would age the same way.

They were set to diverge. Fast mode, the option behind `speed: "fast"`, was removed for Claude Opus 4.6 on June 29, 2026. Those requests fell back to standard speed and standard billing and returned no error. Fast mode for Claude Opus 4.7 was deprecated on June 25, 2026, with removal scheduled for July 24, 2026, after which such requests were set to return an error.

The upsell service had quietly lost its speed, while the menu service faced outright failures. In both cases Anthropic directed fast mode users to migrate to Claude Opus 4.8.